**Q: I'm new to prompt caching on the Claude API. I keep a line like "elapsed: 40s of 120s" near the top of my prompt and update it on every call. Is that okay?**

That placement works against the cache. Prompt caching depends on the beginning of your request, the prefix, matching what was cached. Rewriting a line near the top changes that earlier content, so the prefix no longer matches.

Showing elapsed time against your limit is a sound idea, so move the line instead of removing it. Append the elapsed time after the newest user message, and never add it by rewriting earlier content. Each call then adds a fresh reading at the end, and the clocks you sent on previous calls stay exactly as they were.